"Can tracing fill the hole in my event log?" asks a developer on a museum's collection-cataloging tool. He believes that the agent made a call that left no event in the session, and he hopes that a trace will reveal its timing.

Tracing can't supply that. His tool uses Claude Managed Agents, currently in beta (header `managed-agents-2026-04-01`), with async tools. OpenTelemetry spans, the timed entries that make up a trace, are supported in such sessions, but a call that has no event also has no span. The trace is therefore no second record of eventless calls.

He should treat a missing span for such a call as expected and should not hunt for a fault in his tracing setup. The scripts that make calls have no span of their own either.